**Why `THREAT_MODEL.md` is not written on the first turn**

After the first turn of threat modeling, the draft exists only as the agent's reply text, and `THREAT_MODEL.md` appears in the later interview turn. The cause is one instruction: "Do not write any files yet." It closes the instructions of a prompt that otherwise asks the agent to read the C program `canary.c`, draft a threat model from code alone in the given schema, and be explicit in section 5 (Open questions) about what it could not determine. The Claude Cookbook vulnerability detection agent, a Python Claude Agent SDK recipe dated April 22, 2026, names this prompt `BOOTSTRAP_PROMPT`.